Opening a group DM, creating a channel, or receiving a direct message from a member without a Claude account can put an unfamiliar subject in front of an AWS, Google Cloud, gateway, or authorization server rule that lists exact subjects. The reason is that Claude Tag assigns each of these conversations a separate agent, and the subject in the identity token names that agent. Channels have exceptions: a public channel shared across workspaces in an Enterprise Grid is one case that doesn't get an agent of its own.